Closing the desktop is your job when a computer toolset driver runs under the Anthropic Python SDK's beta tool runner, which never closes it for you. Opening the driver in a `with` statement handles this. Inside the block, the driver object (an instance of your `BetaAbstractComputerToolset20260801` subclass, built here with your desktop `backend` and a `confirm` approval callback) goes straight into the `tools` list, and you iterate over the messages produced by `Anthropic().beta.messages.tool_runner(...)`.

```py
with MyDesktop(backend, confirm=confirm) as desktop:  # closes the desktop on exit
    runner = Anthropic().beta.messages.tool_runner(
        model="claude-sonnet-5-6",
        max_tokens=1024,
        tools=[desktop],
        messages=[{"role": "user", "content": "Take a screenshot of the desktop."}],
    )
    for message in runner:
        print(message)
```